An Owner at an architecture firm gave the office manager access to billing. Knowing that features such as web search have to be switched on company-wide first, he goes looking for a matching master switch for billing administration. He also wonders whether the office manager must turn something on in her own settings.

Neither step exists. In Claude Enterprise, the four-level precedence chain (platform-level overrides, organization-level setting, custom role permissions, user-level setting) applies to capabilities, meaning features like chat or Claude Code. Admin permissions, which open administrative areas like billing, identity, or privacy, aren't gated by an organization-level toggle or by a member's own settings. If a member's custom role grants an admin permission, they have that access. The office manager's role just needs to be set to "Custom," since custom roles only affect those members.